**Q: We want developers off local Claude Code sessions entirely. Setting `disableDesktopLocalSessions` shuts them off everywhere, doesn't it?**

No, it covers only the desktop app. According to Anthropic's enterprise guide to securing coding agents (November 23, 2026), admins can turn off local Claude Code sessions in the desktop app with the managed setting `disableDesktopLocalSessions`, but local sessions can't be turned off in the terminal.

Cloud sessions, which run in an Anthropic-managed environment with a VM for each task, have a separate control in a different place. Whether they are allowed is decided by a cloud sessions toggle for the organization, found in claude.ai admin settings.